A member of a Claude Team or Enterprise organization may see plugins they never added, because the organization manages and distributes them. Some can be switched off when they aren't needed; those were installed by default. Others cannot be switched off or removed, and disabling them in Claude Code isn't possible either. A plugin that behaves in this second way is one the organization has made required.